To tell a user what a run cost at the moment its budget ran out, a Claude Managed Agents client does not have to request the session again. If the client is reading the session stream, the final cost of the work that reached the cap has already arrived there. A child thread's stream would not include it. The figure comes in the `session.usage` event.